**Two business units, two platforms: do bucket failure emails go to the same people?**

*One unit uses Claude Models on Google Cloud (Anthropic managed), and the other doesn't. Both run Enterprise Frontier Safeguards with their own buckets.*

Not necessarily, because the recipient depends on the platform. When a customer-owned bucket for Enterprise Frontier Safeguards (EFS, in beta) fails a check, Anthropic usually emails the organization's members who can manage encryption keys.

Two platforms are exceptions: Claude Models on Google Cloud (Anthropic managed) and Claude Platform on AWS. On those, the email usually goes to the person who completed the organization's setup. For your Google Cloud unit, find out who that was. These emails also cover **Draining** buckets (used before, unused now), and in every case they are usually sent, not guaranteed.